Where a memory store's memories are kept is settled at creation and stays fixed afterward. For Managed Agents on Amazon Bedrock (Claude API beta), a request to `POST /anthropic/v1/memory_stores` that says nothing about this location, or passes null for it, is treated as `{"type": "managed"}`. The optional parameter that carries the choice is `backend`, shown here with null:

```json
{
  "name": "User Preferences",
  "backend": null
}
```